**Q: Is Claude Fable 5.2 cheaper to run than Claude Fable 5.1?**

It depends on the workload, and Anthropic's measurements point in different directions. On a coding benchmark, Claude Fable 5.2 at its default effort cost more per solved task than Claude Fable 5.1. On one research benchmark, Claude Fable 5.2 cost less per task but scored lower.

A newer model therefore does not always save money. Upgrading can be the cheapest lever, often with the new model at a lower effort setting, but that has to be measured on your own traffic before you assume it. Run both models against your eval, sweep effort from the new model's default, and read cost per completed task together with pass rate.